**Q: Anything to prepare before I generate a new key for the Claude Code self-hosted Agent Proxy?**

Yes, two things. Have the command or script that writes the key ready before you issue the key, and confirm where that command or script writes it.

On a Linux VM, the key goes into the existing key file. You start the key script in your own terminal first, then issue the key and paste it when the script asks:

```bash
sudo -u agent-proxy bash /usr/local/sbin/save-agent-proxy-key
```

In Kubernetes, the new Agent Proxy key goes into a new Secret, and you point the proxy pod at that Secret.